**Code review question. A teammate detects budget pauses in Claude Managed Agents by checking whether reported `list_cost` has reached the cap. Fine to approve?**

Ask for a change. The reported `list_cost` is rounded to the nearest cent, which can move it up to half a cent in either direction from the exact amount, while enforcement compares exact amounts. A session capped at $5 (`"500"` in cents) might have consumed $4.996, display a cost equal to its cap, and still be running. The comparison would flag a pause that hasn't happened.

Two signals are dependable: the session going `idle` with `stop_reason: budget_reached`, and the 400 returned on a `user.message` at the cap. Base the check on those.